Each request that the C# Model Context Protocol (MCP) weather server makes to the National Weather Service API involves the same three actions: send a GET request, ensure a success status code, and parse the body stream as JSON. The quickstart gathers them into one helper that tools invoke directly on their `HttpClient`, the extension method `ReadJsonDocumentAsync(this HttpClient client, string requestUri)`.

```csharp
public static async Task<JsonDocument> ReadJsonDocumentAsync(this HttpClient client, string requestUri)
{
    using var response = await client.GetAsync(requestUri);
    response.EnsureSuccessStatusCode();
    return await JsonDocument.ParseAsync(await response.Content.ReadAsStreamAsync());
}
```